# Office hours: what `null` means in TypeScript `defaultHeaders`

These questions concern `@anthropic-ai/sdk` v1, the TypeScript release for API version `2026-10-21`. `defaultHeaders` is the client option that sets headers for requests by default.

**Where does my key go if I set no headers at all?**
The `apiKey` option and `ANTHROPIC_API_KEY` are sent as `Authorization: Bearer <key>`, in the header `authToken` already uses. The same goes for `apiKey` and `ANTHROPIC_AWS_API_KEY` in `@anthropic-ai/aws-sdk`. With `@anthropic-ai/foundry-sdk`, `apiKey` remains in `X-Api-Key`, and with `@anthropic-ai/bedrock-sdk` it was a bearer token already.

**My gateway wants `X-Api-Key`. Is adding that header enough?**
The key would then go out in `Authorization` too. Setting that entry to `null` prevents it:

```typescript
const client = new Anthropic({
  apiKey,
  defaultHeaders: { "X-Api-Key": apiKey, Authorization: null }
});
```

**My client holds no key because the proxy adds one. How do I declare that?**
Put `Authorization: null` in `defaultHeaders`. Version 0 allowed either that or `"X-Api-Key": null`, but v1 accepts the `Authorization` form only:

```typescript
const client = new Anthropic({
  defaultHeaders: { Authorization: null }
});
```

**Do these defaults reach the environment work poller and worker?**
They don't. Those two helpers are given a key of their own, so their requests leave out any `X-Api-Key` and `Authorization` entries from the default headers. The Go SDK behaves alike: `environments.WorkPoller` and `environments.EnvironmentWorker` omit a hand-set `X-Api-Key` from their own requests.